After pausing bulk processing for a month, a podcast-transcript service switches it back on with a one-field update and expects its earlier helper settings to carry over. On Claude Managed Agents (beta), they need to be resent. An `agents.update()` to an agent's existing `multiagent_20261001` block normally merges level by level, keeping omitted keys. A member such as `workflows`, which controls dynamic workflows, is treated differently when the `type` sent differs from the stored one. Going from `disabled` to `enabled`, for example, replaces that member whole. An update containing only `workflows: {"type": "enabled"}` therefore doesn't merge with what was stored. The service should include the member's `inline_agents` and `predefined_agents` in the same `workflows` object as the new `type`, so that the replacement holds the full configuration it wants.